**Which command logs me in to GCP? It came up in the Claude Cookbook RAG eval.**

Run this to authenticate with GCP (Google Cloud Platform):

```
gcloud auth application-default login
```

That command is the authentication step given by a reference answer, the expected response used for grading, in the evaluation of the Claude Cookbook's Retrieval Augmented Generation guide (July 2, 2024). In the recorded run, Claude 3 Haiku generated an answer with the same command, followed by context about using the SDK and making requests afterward. The Claude 3.5 Sonnet judge marked it correct because the core instruction matched exactly and the added material did not contradict it.